`ANTHROPIC_BEDROCK_BASE_URL`, `ANTHROPIC_VERTEX_BASE_URL`, and `ANTHROPIC_FOUNDRY_BASE_URL` aren't read by the Claude apps gateway. If one is set, the gateway logs a warning such as `ANTHROPIC_BEDROCK_BASE_URL is set in the gateway's environment, but the gateway does not read it`. Model requests to that provider's upstreams go to the provider's default endpoint when the upstream has no `base_url`. To use the variable's URL, copy it into the `base_url` key of each upstream the warning names. Otherwise, remove the variable.